Oskar runs IT for a translation bureau and has just switched the inference provider in Claude Desktop on third-party (3P) from Amazon Bedrock to Amazon Bedrock Mantle. His firewall has a broad rule for hostnames that end in `amazonaws.com`, so he expected no network changes. Now the translators' requests don't get through.

Amazon Bedrock Mantle has its own inference host on a different domain:

```
bedrock-mantle.<region>.api.aws
```

It ends in `api.aws`, so the existing rule doesn't match it. Oskar allows this hostname, with his region in place of `<region>`, on the perimeter firewall for HTTPS on port 443. Conversation content goes to this host, because its purpose is model inference.

One setting changes the answer. If `inferenceBedrockBaseUrl` is set, the host of that URL replaces `bedrock-mantle.<region>.api.aws`, and Oskar would allow that host instead, on whatever port the URL names.